**Keeping the plugin marketplace cache when offline**

In an offline environment, the `git pull` for a Claude Code plugin marketplace can fail. A user who wants the cached marketplace already on hand to be retained after such a failure has had an option since release 2.1.90. It takes the form of an environment variable named `CLAUDE_CODE_PLUGIN_KEEP_MARKETPLACE_ON_FAILURE`.